**Where changes to parent organization settings show up**

Renaming a parent organization, switching browser single sign-on for Claude for Intune, editing the domains enabled for Microsoft sign-in, and changing whether owners and admins can create keys with compliance access all share one activity type in Anthropic's Compliance API. These four changes are modeled as `Name`, `ClaudeForIntuneBrowserSSOEnabled`, `MicrosoftLoginDomains` and `ComplianceKeysDisabled` entries in an `updates` array, which sits next to a `parent_organization_id`. Look for them in `GET /v1/compliance/activities` under the type `parent_organization_settings_updated` (object name `ParentOrganizationSettingsUpdated`).